A freelance copywriter named Dev keeps one Claude project for a bakery client and another for a bicycle shop. While drafting a flyer in the bicycle project, he wonders whether things Claude remembered about the bakery's playful tone will creep into the text, and whether what Claude picked up from his ordinary chats will still apply.

Every Claude project has a memory of its own. Inside the bicycle project, Claude draws on two things: that project's memory and Dev's memory from chats held outside of projects. It doesn't use memory from other projects, so the bakery's stays out. If Dev wants a project's memory to be fully separate, he can turn off "Use account memory" under **Memory** on that project's page.